Mei, an Owner on Claude Enterprise, searches Organization settings for the switch that would let developers fetch web pages in Claude Code again. None exists, because her organization moved from the chat-only to the unified HIPAA configuration. After that move, no setting turns on:

- Cowork in the cloud, and Dispatch
- Claude Code Review, Claude Security and Claude Tag
- Self-hosted environments and MCP tunnels, including existing tunnels
- Web fetch in Claude Code (web fetch in Cowork is already unavailable)
- The built-in browser and "Skip all approvals" mode
- Claude Code usage and GitHub analytics, and Channels
- The plugin directory, team memory and memory sync in Claude Code
- Export of Cowork and local sessions

Chat, Projects in chat, web search and Research keep working. Claude Code in the terminal stays available within these limits.